Two administrators at a software consultancy have similar wishes for Claude Code. Leila wants her support engineers to get an identical toolset, with their personal additions switched off. Marcus wants every researcher to have the company's remote search tool automatically, without losing the experiments they have set up.

Leila needs the fixed deployment pattern for MCP servers. She lists the servers she wants in `managed-mcp.json`. Every user gets those servers, and servers that users configure in Claude Code don't load.

Marcus needs the provided servers pattern. He lists the remote servers in `managedMcpServers` in managed settings. Every user gets those remote servers and keeps their own as well.

Both patterns put servers in front of everyone. They differ in what happens to user-configured servers: `managed-mcp.json` stops them from loading, while `managedMcpServers` leaves them in place.